**A colleague told me `/plugin-dev:create-plugin` just takes your one-line description and generates everything without asking anything. True?**

That is mistaken. The `/plugin-dev:create-plugin` command, part of Anthropic's plugin-dev toolkit for Claude Code plugins, asks clarifying questions at each phase of its workflow. Some of the work is automated: it loads the relevant skills automatically, uses agent-creator for AI-assisted agent generation, and runs validation utilities such as `validate-agent.sh` and `validate-hook-schema.sh`. It also guides the developer through testing and verification, and it follows plugin-dev's own patterns while building the plugin.